**Q: Our deployment job runs Claude Setup with `--exe` as SYSTEM on Windows. Stopped installing. Why?**

Claude Desktop v20.24353.0, released on 2027-01-05, changed how Claude Setup behaves on Windows with the `--exe` flag. As administrator, it no longer installed in three situations:

- in a scheduled task without a desktop
- on another account's desktop
- as SYSTEM

Your job falls under the third case. The fix is to keep running Claude Setup as SYSTEM and drop `--exe` from the command. Run that way, it installs the package for everyone, so check that an install for all users on the machine is what your deployment intends.